**Matching a listed channel to Slack's identifiers**

To match a channel listed through the Anthropic Terraform provider with the same channel in Slack, you need the identifiers that Slack itself assigns. A value beginning with `C` or `G` (the provider's documentation gives `C0456EFGH`) names the channel, and a value beginning with `T` (its example is `T0123ABCD`) names the workspace containing it. The `anthropic_beta_claude_tag_slack_channels` data source returns these two strings as `channel_id` and `workspace_id` inside every item's read-only `slack` block.

```text
items.slack.channel_id     C0456EFGH
items.slack.workspace_id   T0123ABCD
```